**How fast do we have to tell Anthropic if something goes wrong with our CVP access?**

There are two deadlines under Anthropic's Cyber Verification Program (CVP). Suspected breaches or misuse involving the grant must be reported to Anthropic within 72 hours. For a security incident, the window shrinks to 24 hours. The 72-hour rule covers suspected breaches or misuse, so it applies even before you have confirmed what happened. One way to report is through your Account team contact at Anthropic. This Incident Reporting requirement holds at all CVP access levels, including Defense Access and Red Team Access, and it also applies when an individual holds the grant.